Four verification modes, named `source`, `contradiction`, `cross_reference` and `temporal`, are available for testing claim objects in the Vouch plugin from the Claude marketplace, and one or more of them can be applied to a list of claims. The list comes back carrying verdicts, `confidence_delta` and quotes. This verification is performed by the component called `vouch-adversary`.